A support lead at an online bookshop lets her agent use every tool from an order server freely, but she wants one tool switched off and another to ask for confirmation first.

In the Anthropic Terraform provider's `anthropic_beta_bedrock_agent` resource, a Managed Agents agent on Amazon Bedrock, she writes entries in `tools.mcp_toolset.configs`. Besides the required `name`, each entry accepts two optional attributes. `enabled` is a Boolean that says whether this MCP tool is enabled. `permission_policy` is the permission policy for this tool. Both override the MCP toolset's `default_config` setting, so the exception touches only the named tool.

```terraform
tools = [{
  mcp_toolset = {
    mcp_server_name = "orders"
    default_config  = { permission_policy = { always_allow = {} } }
    configs = [
      { name = "delete_order", enabled = false },
      { name = "issue_refund", permission_policy = { always_ask = {} } }
    ]
  }
}]
```

The server and tool names are illustrative.